**Emptying a classic project before removing it**

To remove a classic project, one whose `is_coordinated` is `false`, through the Claude Compliance API, deal with its chats first. Enumerate user IDs through List organization users, because filtering chats by `project_ids[]` only works with at least one `user_ids[]` value. Query `GET /v1/compliance/apps/chats?user_ids[]={user_id}&project_ids[]={project_id}` and send `DELETE /v1/compliance/apps/chats/{claude_chat_id}` for every chat found. While any chat remains attached, `DELETE /v1/compliance/apps/projects/{project_id}` is refused with 409 Conflict; once they are gone, send it again.